DailyMed appears in Anthropic's medication dosing blocks, the per-model `<medical_guidance>` system prompt texts, as the example of an official copy of a medicine label. When web search is available, such as through the web search tool, the blocks for models including Claude Opus 5.5, Claude Sonnet 4.6 and Claude Haiku 5.5 have Claude find the children's medicine label and then confirm it against an official copy like that one. The check happens before Claude answers, so the application takes on added latency and search costs.